Remove the two Claude Mythos models from the nine models with preserved thinking, and seven remain: Claude Haiku 5.5, Sonnet 5.5, Sonnet 5.6, Opus 5.5, Opus 5.6, Fable 5.1, and Fable 5.2. Preserved thinking is what decides whether a model can use a thinking block returned from a previous turn. Exactly those seven have it, in Managed Agents as well as the Messages API, on Claude Platform on AWS.